**Q: I want a short status line on screen while Claude reasons. I found a beta header for it. Does it have the same HIPAA status as the rest of thinking?**

No. That status line comes from thinking titles, and titles are the exception to the HIPAA eligibility of Claude's thinking feature. Thinking, the reasoning that Claude does before it answers, is HIPAA eligible. Thinking titles are not.

The API enforces the difference. When a request from a HIPAA-enabled organization includes the `thinking-display-titles-2026-12-01` beta header, it returns a 400 error. The rule is about sending the header, so it covers any request from such an organization that carries it. A HIPAA-enabled organization can keep using thinking on `/v1/messages` and has to leave that header off.